A transcript viewer for a car-dealership chat, written in C#, colors Claude's replies differently from the buyer's and sometimes makes an edited copy of a turn. Both features break on `Anthropic` v13, the SDK version for Claude API version `2026-10-21`.

`MessageParam` is now a union of three role classes. Its `Role` and `Content` can still be read, but `Role` holds a `MessageParamRole` (`BetaMessageParamRole` in beta):

```csharp
// v12
if (message.Role.Value() == Role.Assistant) { }

// v13
if (message.Role.Value() == MessageParamRole.Assistant) { }
```

Neither property can be set on the union, so a `with` expression belongs on the role's class, such as `AssistantMessageParam`. Get that class through `TryPickUser`, `TryPickAssistant`, `TryPickSystem`, `Switch`, or `Match`. If the viewer handles beta messages, it needs a null check: `BetaMessageParam.Content` can be `null`, since `Content` is optional on `BetaSystemMessageParam`.